Halfway through a change of mail vendors, an engineer at a meal-kit company deleted the old vendor's hostname from the settings file and planned to add the new one after lunch. He restarted the server behind the menu-planning agents, and it did not come back.

The leftover lines explain the failure. A self-hosted Claude Managed Agents server treats `mail.host`, `mail.from` and `mail.recipients` as required once any `mail` setting other than the password is present. Even a lone `mail.port` or `mail.username` triggers the rule, and the server doesn't start with one of the three missing. He restores a complete block:

```yaml
mail:
  host: smtp.example.com
  from: cma-server@example.com
  recipients:
    - kitchen-tech@example.com
  username: mailer
```

The new vendor's password goes in `CMA_MAIL__PASSWORD`. Timing matters for the restart, since it fails any risk detection check that is running.